**The `user` and `managed` roles in the Claude Enterprise Admin API**

`user` and `managed` are the only roles that the Admin API assigns in a Claude Enterprise (claude.ai) organization. The limit applies both when an invite is created and when a member's role is updated. The owner role and the membership admin role are out of the API's reach. Administrative roles are assigned in claude.ai organization settings, and a member who holds one cannot be modified or removed through the API.